**Can Claude Science run my analysis on my laptop, or is it cloud only now?**

It can run on your own machine. Claude Science (beta) in Claude runs code in the cloud by default, but through the Claude desktop app it can also run code on a Mac, a Linux computer, or a Windows PC. If you're on an Enterprise plan, your admin has to turn this on before you can use it.

On a Mac or Windows PC, that code runs in a virtual machine by default, to help protect your computer. The virtual machine is kept separate from your other software and from any files you haven't added. To give the code data to work on, add folders to the chat: it can read files in those folders and save files to them.